Sometimes a Zoom Meeting SDK app on Electron shows its interface but never gets into the meeting. The likely causes are a role, ZAK or password field that is wrong, or meeting data that is invalid; the ZAK is the credential used, when needed, for flows where a host starts the meeting. The Zoom plugin in the anthropics/knowledge-work-plugins repository gives this diagnosis in the fast decision tree of its Meeting SDK Electron 5-Minute Preflight Runbook.